An editor reviewing a colleague's social post keeps striking out big adjectives and wants a rule to point to instead of personal taste. Tribe AI's Brand Voice plugin handles this as terminology compliance, meaning that a brand's preferred terms are used and its prohibited terms are absent.

The LinkedIn post example in the plugin's brand-voice-enforcement skill shows the rule at work. The enforced post launches a feature without the words "revolutionary" and "game-changing", which the annotation marks as prohibited terms. It reports a beta result in their place: "23% fewer lost deals from delayed follow-up."

Those two words are prohibited in the example for a fictional B2B SaaS company. During enforcement, the example's specifics are replaced with data from the user's actual brand guidelines and context, so the editor checks drafts against the terms her own company prefers and prohibits.